Sellers using Ingrid's marketplace back-office agent keep it open through long working sessions, and tool results pile up. She wants relief without touching the saved conversation.

A deployment built on Anthropic's commerce-agents repository can set `clear_tool_results_above_tokens` in `commerce_common/config.py`. It is 0 by default because the feature is in beta. Past that many input tokens, the API clears the oldest tool results from its own copy of the conversation, server-side. The stored history and its thinking blocks stay untouched. `context_management_request_fields` handles this, and `docs/deployment.md` has the header and the platforms.

Ingrid should not set the number low. Each clearing re-reads the messages after the cleared results instead of taking them from cache, so the commerce-prompt-caching skill says the trigger belongs near the API's 100,000 default.